Researching U.S. law in Claude with citations that can be opened and checked is the purpose of a marketplace listing published by Paxton. A user brings a legal research question, and according to Paxton the connector turns it into authorities the user can inspect and verify personally. The listing appears in the Claude marketplace under the name Paxton Legal Research.